**Adding a notification config to the Case bucket after deployment**

*We've deployed the Enterprise Frontier Safeguards setup file on AWS. A teammate wants to switch on the bucket's own notifications for Safety Case alerts. Any objection?*

Yes: Anthropic doesn't recommend changing the Amazon S3 Case bucket's notification settings to get alerts. The setup file for Enterprise Frontier Safeguards (beta on Claude Platform) asks you not to edit the bucket's configuration once it's deployed. The one exception is setting `ReviewExpiryDays`, which controls how long Safety Cases, Safety Notices and responses are kept.

Your teammate can get alerts while leaving the bucket unchanged, either by listing `review-cases/` and `review-notices/` on a schedule with `ListObjectsV2`, or by matching CloudTrail data events in an Amazon EventBridge rule.